**Briefing: Harmonic for Claude and Team Networks**

**What it is.** Harmonic appears in the Claude marketplace on claude.com as a listing that users can add to Claude. Its address is claude.com/marketplace/plugins/harmonic, and its tagline reads "Discover, research, and enrich companies and people."

**What it draws on.** The underlying data is proprietary to Harmonic. The listing puts its reach at millions of companies plus the people behind those companies, and it offers that data for searching, enriching and researching startups and other companies.

**What it adds for a team.** Alongside Harmonic's own data, users get access to their team's network mapping. Three of the listed tools concern this area:

- `list_people_in_team_network`, named for the people in a team's network
- `list_companies_in_team_network`, named for the companies in a team's network
- `get_company_user_connections`, named for connections between a company and users

A team researching a startup therefore has two kinds of information available through Claude. One is Harmonic's data about companies and their people, and the other is the mapping of the team's own network.

**What the listing claims.** Harmonic is described as an AI-powered research agent that is built into the user's workflow. The listing attaches three benefits to it: discovering startups earlier, researching them faster, and acting with confidence. These benefits are stated as the listing's claims about the product.